**My script crashed before it logged the upload result. I remember the file was called `report.pdf`, but the ID is gone. Is it recoverable with Claude's TypeScript SDK?**

Yes. Iterate `client.files.list()` and read `f.id` next to `f.filename` to spot your upload in the Files API:

```typescript
import Anthropic from "@anthropic-ai/sdk";

const client = new Anthropic();

for await (const f of client.files.list()) {
  if (f.filename === "report.pdf") console.log(f.id, f.size_bytes);
}
```

The printed ID is a string such as `file_011CNha8iCJcU1wXNR6q4V8w`. That string is the argument that `client.files.retrieveMetadata`, `client.files.download` and `client.files.delete` take. Listing is free. Use SDK 0.119.0 or later and send no beta header. This works only where the Files API exists, which excludes Amazon Bedrock and Google Vertex AI.